A freelance developer deep in a refactor hates the pause that comes when a long Claude Code conversation fills up and gets summarized. The wait tends to arrive just as she is ready to move on.

Precompute compaction addresses that pause. With it, Claude Code can write the summary of your conversation in the background before the context fills, so there is less waiting when automatic compaction runs. The feature has a cost: every background summary counts toward your usage. It can run on Pro, Max, Ultra and Team plans in supported session types and needs feature-flag fetching. The setting `precomputeCompactionEnabled` controls it. If she decides the usage matters more than the shorter wait, she can set that key to `false`.